An attestation comment in claude.ai Security posture holds up to 2,000 characters. It is the answer to a question that the page can ask when a person attests, meaning records how the organization stands on a control, and the page sometimes requires that answer. The Compliance API does not deliver it. The endpoint for current results returns no comments, and an Activity Feed activity neither includes a comment nor shows that one exists.